**Getting a ready-made teleport command for a Claude Code cloud session**

While viewing a Claude Code cloud session, you may want to carry it on in your terminal without assembling `claude --teleport <session-id>` by hand. The finished command has to be executed from a checkout of the repository the session works on. One way to obtain it is to type `/teleport` into the cloud session, which returns the command for that session. The other is the session menu at claude.ai/code, where you choose **Open in > Terminal (copy command)** and paste the result into your shell.